Marta maintains internal tooling for a logistics company. Her Claude Code mod adds a slash command when a session opens, and she wants an automated check that this startup code works without opening a real session.

A TypeScript test run with `claude plugin test` can fire the `session.start` event, which never runs by itself in a test. She needs two stubs, which are functions registered with `on` that answer in Claude Code's place, followed by one call on `$`, the test's stand-in for Claude Code:

```typescript
on('session.start', () => ({ cwd: '/work' }))
on('command.register', () => ({ value: undefined }))
await $.session.start({ surface: 'terminal', isInteractive: true, cwd: '/work' })
```

The first stub answers the event after her hook passes it on with `next(e)`. The second is needed because her hook calls `$.command.register`. The last line fires the event, which runs her `session.start` hook. Both stubs go before the first call on `$`.